Which stored credential is the dead one? An engineer at a boat-charter booking site is looking at a cluster that hosted both the old and the new connection between Claude and the availability calendar, and the names look alike.

The old one was a Helm install of a Claude Enterprise MCP tunnel marked "This is a beta tunnel". Its credential is the old install's Kubernetes Secret. By default that Secret is called `mcp-tunnel` and sits in the `mcp-tunnel` namespace.

Timing matters: deleting it is the last step of the replacement, after the old install is stopped and an Owner has archived the old tunnel. If the old tunnel had several installs, delete the credentials for each one. The delete commands must not name `mcp-tunnel-3`, which is the new install's name.